**Carrying partial output into a retry after a refusal**

A refused Claude API response may already have streamed some text and server-tool blocks. To bring that output into the retry, keep the request body unchanged and append a single `assistant` message containing the partial text and the paired server-tool blocks, removing trailing whitespace from the last text block. Ending a request on an assistant turn is called prefill, and a model that otherwise rejects it accepts this one instance because the beta `fallback_credit_token` authorizes it. This redemption method is called the appended-assistant form, and it is unavailable when `output_format` is set or `tool_choice` is forced.